When a prospect comes through a shared connection, three messages spread across two weeks cover the approach. The opener names that connection and makes a direct ask in no more than 150 words. Five days later, a note of at most 70 words explains why the offer is relevant to this person's situation. Fourteen days after the start, a close-out capped at 50 words says the sender will let the referrer know they tried. Anthropic's Small Business plugin defines this schedule as the warm or referral pattern of its outreach-composer skill.